Yuki supports an insurance brokerage whose staff use Claude in their Microsoft 365 apps without Claude accounts, connecting through an outside provider. An underwriter tells her that Claude answers normally in Excel and Word, while in Outlook his messages fail and he cannot find the menu for choosing a model.

This setup is Claude for Outlook connected through a third-party platform, which is generally available and works without a Claude account. The fact that bears on his symptom is model support: on a third-party platform, Outlook supports fewer models than the Excel, PowerPoint, and Word add-ins do.

So success in Excel does not show that the same model is supported in Outlook. When Outlook messages fail or the model menu is missing on a third-party platform, Yuki should look at Outlook's narrower model support as the place to begin troubleshooting.